**I do the scheduling here. When the Claude for Manufacturing morning report finds a problem, does it go and change my schedule?**

No. For each significant exception, the `daily-production-report` skill in Anthropic's Claude for Manufacturing plugin has Claude draft a reschedule or changeover move for the scheduler, and the move is never applied. The draft sets out the specific move, what it displaces, what still misses its date, and what was checked versus not checked. The skill writes nothing to any system of record, so the proposal reaches you as text in the report.